**Should a 429 kill the job?**

*My Go batch script treats any 4xx from the Claude API as fatal, since 4xx means my request is broken. It keeps dying on 429 halfway through.*

A 429 is the exception to that rule. It's a `rate_limit_error`, and the handling for an `*anthropic.Error` with `StatusCode` 429 is to back off, meaning wait before sending again, and then retry the request.

```go
var apierr *anthropic.Error
if errors.As(err, &apierr) {
    switch apierr.StatusCode {
    case 429:
        // back off and retry
    }
}
```

One case differs: the Claude API also returns 429 when a monthly spend cap is reached, and a spend-cap 429 is not retryable. Statuses such as 400, 401, 403 and 404 can stay fatal in your script.